# Review notes on a Claude Tag pilot cost report

A draft plan proposes reporting what each department spends on Claude Tag, which is Claude working in Slack, during a pilot that a promotional credit covers. Four statements in the draft need changes.

**Draft: "Sales and Support will share one channel, and we will read each department's cost from the per-channel breakdown."**
A shared channel produces one combined figure. For showback or chargeback, each channel should map to one team or department and have its own scope. The breakdown then serves as the per-team report, and a per-channel spend limit works as that team's budget.

**Draft: "We will copy weekly figures from `claude.ai/admin-settings/usage/claude-tag`."**
That usage page does list spend by channel, but it leaves out anything a promotional credit pays for. Covered usage will read $0.00. The **List price** column of the **Spend by channel** table at `claude.ai/analytics/claude-tag` includes it for the current month.

**Draft: "All one-to-one DMs with Claude come out of the organization's usage balance."**
One-to-one DMs are handled separately from channel work, and the payer depends on the sender. When the member has connected a Claude account, the DM bills to that person's own seat. When the member hasn't connected one, the DM can bill to the organization's usage balance.

**Draft: "The category chart shows everything staff do with Claude in Slack."**
The Engaged, Proactive, Scheduled and Monitoring split on the analytics page describes channel spend. It excludes one-to-one DMs from members with a connected Claude account, because their seats carry that cost. The report should state this exclusion beside the chart.